Half of the setup for a campsite-reservation agent lives in Terraform. The other half, the token for the booking system, is entered by hand after each rollout, since the developer assumes that Terraform would write it into its saved state.

The manual step is unnecessary with the Anthropic Terraform provider (beta). On `anthropic_beta_vault_credential`, the secret arguments are write-only, and `token_wo` and `secret_value_wo` are two examples. Terraform passes a write-only value to the API without ever recording it in state or in a plan.

The variable that feeds such an argument should be declared with `ephemeral = true`:

```hcl
variable "booking_token" {
  type      = string
  ephemeral = true
}
```

He then sets `token_wo` to `var.booking_token`. One caution applies later: Terraform can't tell when a write-only value changes, so a replacement token is sent only when `token_wo_version` changes as well.